Message Batches API usage is subject to a pair of limits. The first counts HTTP requests made to the API. The second counts the requests that are in need of processing. Neither has a bearing on the Messages API, whose rate limits are not affected by batch usage. A developer planning a large asynchronous job on Claude Platform should consider both batch limits.